Convex MCP is recommended by the claude-automation-recommender skill, part of the Claude Code Setup plugin, for projects whose backend is Convex, which the skill describes as a reactive database, server functions, auth, storage and scheduling all on one platform. MCP means Model Context Protocol. The skill looks for these signals:

- `convex` in dependencies, a `convex/` directory, or `convex.json` at the repo root
- `useQuery`, `useMutation` or `useAction` from `convex/react`, indicating real-time or reactive UI
- `convex/react-native` in dependencies, for mobile
- `@convex-dev/agent` in dependencies, for AI, chat or agent features